**A locked-down server that Windows laptops can't reach**

Aiko supports a mixed team. Their shared server permits only one session on each SSH connection, and the Mac users open Claude Desktop sessions on it while the Windows users can't connect.

The server's `sshd_config` contains:

```
MaxSessions 1
```

For SSH remote sessions, where Claude Desktop runs Claude Code on the host, devices can connect to such a host only with their OpenSSH client. The app's built-in SSH client needs several sessions on one connection. macOS and Linux devices use the OpenSSH client by default and need Claude Desktop 3.1623.0 or later. Windows devices must be set to use the OpenSSH client for every host.

If Aiko can change the server, she can instead raise the limit, for example to OpenSSH's default of 10.